The modified-thinking error from the Claude API is a 400 `invalid_request_error` with a recognizable message. It begins with the location of the offending block, for example `messages.1.content.0`, and contains:

```text
`thinking` or `redacted_thinking` blocks in the latest assistant message cannot be modified. These blocks must remain as they were in the original response.
```

This is separate from the prefix check, whose error reports that a block is bound to a different conversation. For that reason, setting `prefix_mismatch_behavior` might not resolve the modified-thinking error.